# Participant Join and Host Start Compared: Zoom Meeting SDK for React Native

The Zoom plugin in Anthropic's knowledge-work-plugins GitHub repository describes two flows for entering a meeting through the Zoom Meeting SDK React Native wrapper. One is for a participant who joins a meeting, and the other is for a host who starts one. In the plugin's notation, each flow is a pair of calls.

Participant join:

```
initSDK(jwtToken)
joinMeeting(meetingNumber, password)
```

Host start:

```
initSDK(jwtToken)
startMeeting(zoomAccessToken=ZAK, meetingNumber)
```

**What the flows share.** Both begin with `initSDK(jwtToken)`. The `jwtToken` argument carries a Meeting SDK JWT, the token that authorizes the SDK, so it appears whether the user is a host or a participant. A `meetingNumber` is also supplied in the second call of each flow.

**Where they differ.** The second call changes with the user's role. A participant's app calls `joinMeeting` with the meeting number and a password. A host's app calls `startMeeting`, whose `zoomAccessToken` argument is set to a ZAK token, the token for starting a meeting as host.

| | Participant join | Host start |
|---|---|---|
| First call | `initSDK(jwtToken)` | `initSDK(jwtToken)` |
| Second call | `joinMeeting` | `startMeeting` |
| Arguments of second call | `meetingNumber`, `password` | `zoomAccessToken=ZAK`, `meetingNumber` |
| Meeting SDK JWT used | Yes | Yes |
| ZAK token used | No | Yes |

Counted by tokens, the participant flow involves one (the Meeting SDK JWT) and the host flow involves two (the Meeting SDK JWT and the ZAK token). The `password` argument is shown only in the participant flow.